**Q: New action template for the Claude Agent SDK email-agent demo: which folder? And where do types and logs live?**

Action templates, the definitions behind the demo's one-click chat operations, are TypeScript files in `agent/custom_scripts/actions/`. Example filenames describe a specific job, such as `archive-old-newsletters.ts` for archiving newsletters older than 30 days or `forward-bugs-to-engineering.ts` for forwarding bug reports to the engineering team. Shared type definitions are one level up, in `agent/custom_scripts/types.ts`. Execution logs are stored in JSONL format in `agent/custom_scripts/.logs/actions/`.

```
agent/custom_scripts/
├── actions/
│   ├── archive-old-newsletters.ts
│   └── forward-bugs-to-engineering.ts
├── types.ts
└── .logs/
    └── actions/
```